**An instruction near the end of a file goes unused**

Imagine an Agent Skill whose validation rules appear near the bottom of a long file, and that file is linked only from a second reference file. Claude might look at just the opening lines, for example with `head -100`, and never reach those rules. The cause is the link structure: the file is a nested reference, two hops from the Skill's entry point. Moving the link up into `SKILL.md`, the main file, fixes it. Anthropic's name for this practice is keeping references one level deep.